**Rereading a helper's work from earlier in the session**

After lunch, Beatrix returns to her Claude Code terminal and wants to see how a helper investigated a parsing bug that morning. It is long gone from the list of tasks, and she has been asking Claude to recount the steps.

In Claude Code v2.1.319 or later, she can reopen the transcripts of some subagents, the assistants that handle delegated tasks, after they have left the `/tasks` list. Beatrix runs `/tasks` in the terminal. If a detail view opens, she presses the key it labels `go back`. She then opens the **Earlier in this session** row and presses `Enter` on the subagent she wants.

This applies to only some subagents, so a particular one may not be available to reopen.